**The screen as an attack surface in desktop agents**

An agent built on the computer toolset of the Claude Python or TypeScript SDK (beta) works from screenshots, so whatever is displayed steers Claude's next action. Anyone who controls a web page or a notification controls part of that display, and can try to get Claude to type into the wrong window or to set off an action with real effects. All screen content is therefore untrusted, and window titles and clipboard text are included. Your code shouldn't run such content or forward it unchecked.

How much harm an attempt can do depends on what the desktop offers. A terminal, run dialog, or launcher is a particular hazard: once it has keyboard focus, `type`, `key`, and `hold_key` execute whatever Claude types, and a click can start a program. Leave these off the desktop unless the task requires one. When it does, put a person's approval in front of both keyboard input and clicks, and confine the desktop so that a command reaches only what the task needs.

Approval comes from `confirm`, the callable you pass to the driver (the class that operates the desktop). It is given the tool and its input but not the screen, so a click on a "Buy" button and a click on an empty area both arrive as `left_click`. Which tools deserve gating follows from which applications are reachable.

Isolation limits the remaining exposure. For anything beyond a throwaway machine, give each session a dedicated, minimal-privilege container or VM that has no credentials and no host mounts, and install only the applications needed for the task. The code that calls the Claude API runs outside that environment.